An exponent of 4.5 is used to discount the terminal value of a 5-year discounted cash flow model when cash flows are treated as arriving mid-year. The general rule is that present value equals `Terminal Value / (1 + WACC)^Final Period`, with WACC standing for weighted average cost of capital and the final period chosen to reflect timing. Claude receives this instruction from DCF Model Builder (`dcf-model`), a skill in the model-builder agent plugin of anthropics/financial-services.